**Decision guide: what to connect, upload or switch on for a Claude proposal deck**

Claude can build a sales proposal presentation, and a few setup choices shape the result. Match your need to the option below.

| What you need | What to do |
|---|---|
| Slides based on real client materials | Enable the Google Drive integration |
| Slides in your company's colors | Upload your logo |
| A cohesive story from many documents | Raise the effort level or turn on thinking |

**Does the content live in your files?** If the proposal should draw on discovery notes, the client's RFP (request for proposal), a competitive analysis or earlier proposals, Claude needs the Google Drive integration enabled so it can search for those documents and pull from them.

**Should the deck look like it came from your company?** Provide the logo as an upload, for example a JPEG. Claude extracts its colors and applies them for brand consistency across the slides.

**Is the task complex?** This choice is optional. The effort level is a setting in the model menu, and raising it suits multi-step work such as a proposal deck. Thinking is a toggle that is available only if your model has it. With either one, Claude gives consideration to sophisticated layouts and to narrative structure throughout the slides.

Higher effort helps when several sources have to become one narrative, because Claude gets time to plan how the parts connect. It also reasons through slide structure and visual hierarchy with more care, which leaves you less layout and formatting to fix afterward. Decks that carry data visualizations or complex information show a noticeable difference in polish.